Your Rust types can be the origin of the JSON schemas that you use for structured outputs with the Claude API. In Anthropic's beta Rust SDK, deriving schemas from types is an opt-in capability, so the `anthropic` crate puts it behind a Cargo feature. That feature is called `schemars`, and this command adds the crate with it switched on:

```bash
cargo add anthropic --features schemars
```